**Three skills that write to buyers, compared**

The Review Replies for Etsy plugin in the Claude marketplace has three skills, or named tasks, that produce text addressed to buyers: `reply-to-reviews`, `handle-bad-review` and `buyer-follow-ups`. According to the plugin's listing, they differ in what prompts them and in what they produce.

| Skill | What it produces | When it is meant to be used |
|---|---|---|
| `reply-to-reviews` | Drafts of public replies, in the seller's voice and the buyer's language | The seller wants to answer, respond to or thank for reviews, or asks for a reply to a pasted review |
| `handle-bad-review` | A calm public reply and a private message to the buyer | The seller got a 1, 2 or 3 star review or is upset about a review |
| `buyer-follow-ups` | A view of which buyers are due a message, with the text ready to send | The seller wants to follow up on orders or thank buyers |

The first two skills both begin from a review. The general one, `reply-to-reviews`, is described as drafting public replies. The narrower one, `handle-bad-review`, is for negative or unfair reviews and pairs its public answer with a private message.

The third skill begins from a different question, namely which Etsy buyers are due to hear from the seller. The messages that `buyer-follow-ups` covers include a thank-you, a shipping note and a review request. Thanking therefore appears in two skills: a public thank-you for a review falls under `reply-to-reviews`, while a thank-you message that a buyer is due falls under `buyer-follow-ups`.